**Picking a way to schedule work in Claude Code**

Start from what the job needs. When it has to run dependably even though your computer may be off, choose a cloud task. When it has to read files or use tools on your own machine, create a Desktop task in Claude Code Desktop. When you only want to check something repeatedly for a short while inside a session you already have open, use `/loop`. Those are the three scheduling options Claude Code offers for recurring or one-off work.